A developer runs a TypeScript agent in auto mode, where a classifier makes permission decisions. His app knows that a query tool returns data from a disposable test database, and he wants the classifier to have that information about the result.

In the TypeScript Claude Agent SDK v0.3.236 or later, a `PostToolUse` hook callback, which runs after a tool call succeeds, can return `classifierContext`. It is a short note about the tool call's result for the auto mode permission classifier:

```typescript
const annotate: HookCallback = async (input, toolUseID, { signal }) => {
  return {
    hookSpecificOutput: {
      hookEventName: "PostToolUse",
      classifierContext: "This result came from the disposable test database."
    }
  };
};
```

The note is subject to a length cap and a synchronous-only rule. Because the callback runs in the application's own process, the classifier may weigh a user statement relayed in the note as user intent, so he is careful about what he attributes to the user.